"We'll flip it on for the trial and flip it back later," says the developer of a cinema chain's film-blurb writer. He means the deletion safeguard on a shared Azure vault that he hopes to use for the chain's own Claude encryption key.

That plan can't work. Customer-managed encryption keys (CMEK) for Claude Platform and Claude Enterprise require purge protection on the Azure Key Vault, and the setting is one-way. The vault's `properties.enablePurgeProtection` value, readable with `az keyvault show`, must be `true`. If it comes back as `false` or `null`, purge protection has to be turned on first, and it can't be turned off again afterward. Before changing the shared vault, he should check that its other users accept a permanent setting, or choose a different vault that meets the CMEK requirements.